**`slack_channels.list` and `slack_channels.delete` (Claude Tag, Anthropic Python SDK, beta)**

`client.beta.organization.claude_tag.slack_channels.list(**params)` lists Claude Tag Slack channels through GET /v1/organizations/claude_tag/slack_channels and returns `SyncPageCursor[BetaClaudeTagSlackChannel]`. On the same beta resource, `delete(id)` deletes one channel resource through DELETE /v1/organizations/claude_tag/slack_channels/{id}. It takes only the `id`, and its return type is `BetaClaudeTagDeletedSlackChannel`.

```python
channels = client.beta.organization.claude_tag.slack_channels.list(**params)
deleted = client.beta.organization.claude_tag.slack_channels.delete(id)
```